# A pairing session: why the read comes before the delete

Two engineers are building a cleanup job on the Compliance API for their Claude Enterprise organization. Their Compliance Access Key has both `read:compliance_user_data` and `delete:compliance_user_data`.

**Priya:** My job deletes the chat, then looks up whichever files are left over.

**Tomas:** That second step has nothing to query. Once a chat is deleted, no endpoint lists its remaining files by chat, and Get chat messages stops returning their IDs.

**Priya:** I assumed the files Claude handed the user went away with the chat.

**Tomas:** Almost all of them do, in the unified Claude experience. A file is kept if another chat or project in our organization uses it. And anything Claude gave before October 8, 2026, can stay regardless of how the chat gets deleted.

**Priya:** So I call Get chat messages first. Which fields?

**Tomas:** Gather every `claude_file_` ID from `generated_files`, plus those in `files` on assistant messages. Treat the result as possibly incomplete, because the endpoint might not list every file that remains.

**Priya:** Do the file deletes also have to happen before the chat delete?

**Tomas:** No, only the collection does. You can send the IDs to Delete file before or after. A 404 comes back for a file that is already deleted. Be careful with shared files, though: Delete file removes one even if a different chat or project still uses it, and there is no recovery window.

**Priya:** This chat also produced a code artifact.

**Tomas:** That needs its own call. Code artifacts that Claude created in the chat, and ones a user created by sharing content from it, outlast the chat. Remove them with Delete code artifact.